Status news on a closed deal may arrive as a document from outside counsel or from a workstream owner. To bring it into the integration tracker, Claude is instructed to read the file and pair each described item with a tracker entry, using either the counterparty name or the workplan item description, then revise the status fields. Unmatched items get a flag because they could be new additions. Anthropic's corporate-legal plugin calls this the upload update, part of Mode 4 (`--update`) of its integration-management skill.